**Decision guide: matching a need to a Tinyphone skill**

The Tinyphone plugin in the Claude marketplace ships with a connector named Tinyphone, which connects to mcp.tinyphone.app, and with skills that each address one topic. This guide matches three common needs to the skill that covers them.

*Someone else should help manage the phones.* The skill is tinyphone-family-members. Its subject is the people who manage a family's phones in Tinyphone, for instance a second parent, a grandparent or a sitter who is helping. It also covers their roles and how to invite someone.

*The phone to simplify is your own.* The skill is tinyphone-focus-phone. It deals with turning your own iPhone, or an old one from a drawer, into a phone with fewer apps through Tinyphone. The options that it names are Essentials, Dumbphone and iPod, and it includes using another mode for a while when you need it.

*Guided Access is failing.* The skill is tinyphone-guided-access, which concerns Guided Access on both iPhone and iPad. For cases where Guided Access will not start, it looks at being outside an app, at the Accessibility Shortcut and at the iOS 26 "Guided Access Unavailable" reports. It also covers Guided Access that will not end.

If none of these three fits, the plugin's other listed skills are tinyphone-cannot-do, tinyphone-compare and tinyphone-lost-phone.